Look at the very start of the continuation's `content` to find a page whose retrieval was postponed. The Claude API delays a directly called web fetch whenever a client tool, one your code executes, was requested alongside it, and runs it only after your `tool_result` blocks come back. The next response carries its own `stop_reason`, for example `end_turn`, and places the fetched page ahead of Claude's new text in a block of type `web_fetch_tool_result`.